# Worked example: a coaching simulation on Hume AI's EVI

**The setting.** EVI is Hume AI's voice-to-voice AI platform, integrated with Anthropic's Claude. In Anthropic's case study on Hume, founder Alan Cowen described one customer that was using EVI for immersive coaching simulations. Managers practiced delivering feedback to a defensive direct report.

**What the customer observed.** According to Cowen, the customer found that Claude 3.5 Sonnet through EVI "adapts to complex personality traits throughout a long conversation." He placed this within a wider pattern: Hume's users say they love Claude 3.5 Sonnet and find its personality a very good fit for EVI.

**How Hume's measurement advice would apply.** The case study gives no outcome figures for this customer, but it does state Hume's general advice. Hume encourages customers to look beyond traditional metrics and measure impact through user wellbeing. That means tracking customer satisfaction and also how interactions affect users' overall experience over time. Applied here, a manager's satisfaction with one session would be only part of the assessment.

**The link to trust.** Hume regards personalization as key to building trust in AI. Cowen said people will need their own personal AIs and that these should have recognizable voices: "You recognize this AI as your personal AI based on its voice, and there's a big psychological impact of that."

**The shared aim.** Cowen called Hume and Anthropic "mission-driven, research-based companies with strong scientific cultures and a long-term focus on AI alignment." The case study states their joint goal as making sure that voice AI, as it becomes ubiquitous, optimizes for human wellbeing and builds genuine trust with users.